**Worked example: one terminal session on Claude Code 2.1.319**

A developer runs Claude Code 2.1.319 in the terminal through Bedrock. Four moments in the session show changes made in that release.

1. *An MCP server runs a tool call as a task.* MCP tasks work here even though there is no feature-flag fetching. Version 2.1.319 made that true for Bedrock, Vertex, Foundry, LLM gateways and `DISABLE_TELEMETRY`. Had the developer set `CLAUDE_CODE_DISABLE_MCP_TASKS=1`, MCP tasks would be off.

2. *The developer interrupts.* A new message interrupts the turn while a tool call is still running, and the call finishes afterwards. The developer's PostToolUse hook, a hook that runs after a tool call, still runs on it and has up to 10 seconds to finish.

3. *Safeguards stop a subagent.* Claude had handed part of the work to a subagent, and safeguards halted it. The instruction Claude receives changed in 2.1.319. It is now told to retry with a narrower prompt or to tell the developer, instead of doing the work itself.

4. *A loop stops.* The developer starts a self-paced `/loop`, and one of its turns finishes without rescheduling. The loop ends there, with no fallback wakeup scheduled. A developer who relied on that fallback can keep the old behavior by starting the session this way:

```bash
CLAUDE_CODE_LOOP_KEEPALIVE=1 claude
```